Priya sells office cleaning contracts, and many leads in her CRM are just a name with no company record. She wants to know how large each prospect's firm is before deciding whom to call.

For the customer follow-up headache, the `smb-onboard` checklist in Anthropic's Small Business plugin allows one optional third connector category, after CRM and mail in its matrix: lead data and enrichment. It fills in company size and industry when the CRM's leads carry no company record.

Because this kind of tool is metered, with credits charged per row, the checklist says it is never the first ask and is never named by vendor there. If Priya already has one, it is connected after the CRM, and `lead-triage`, the recipe that ranks callbacks, uses it. If she does not, `lead-triage` runs without it.